**Is there anything on Claude Platform where tools get called from inside a script? I don't know what to search for.**

The term you want is Programmatic Tool Calling, abbreviated PTC. With PTC on Claude Platform, a script runs and tools are invoked from code. A script that calls a lookup tool is the kind of thing it covers. To evaluate it, learn the setup, the script execution model (how the script gets run), and how a tool is invoked from code. Also read about when PTC pays off, and decide from that whether it suits your workload.